**Filling in a model comparison table. Need the Claude Sonnet 5 row: release date, context, output cap, price. I have the price marked "promo."**

Here is the row for Claude Sonnet 5:

- **Model ID:** `claude-sonnet-5`
- **Launch date:** June 30, 2026
- **Context window:** 1M tokens
- **Maximum output:** 128k tokens
- **Price:** $2 / $10 USD per MTok (million tokens)

Remove the "promo" label. The $2 / $10 figure was announced as introductory pricing at launch, but it was made the standard price on August 10, 2026. A footnote is worth adding for cost comparisons: Claude Sonnet 5 used a new tokenizer that produced approximately 30% more tokens for the same text, with the exact increase depending on content and workload shape.